An integration engineer named Tomás has only the address of a hospital's test FHIR server and needs to learn where his app should send users to log in. The smart-auth.md file of the fhir-developer skill, in Anthropic's Claude for Healthcare plugin, gives the answer. Under SMART on FHIR, the OAuth 2.0-based authorization framework for FHIR APIs, servers must publish their authorization configuration at a discovery endpoint:

```
GET /.well-known/smart-configuration
```

The JSON response contains `authorization_endpoint` and `token_endpoint`, the two URLs he needs. It also lists `token_endpoint_auth_methods_supported`, for example `client_secret_basic` and `private_key_jwt`, along with `scopes_supported`. A `capabilities` array holds values such as `launch-ehr`, `launch-standalone`, `client-public`, `client-confidential-symmetric`, `permission-v2` and `sso-openid-connect`.